**`BaseModel#to_h` and explicit `nil` in the Anthropic Ruby SDK**

`BaseModel#to_h`, like a request hash, keeps a key if it was ever set. An explicitly assigned `nil` therefore serializes as `null`, and the API treats `null` differently from a key that was omitted. The repository's CLAUDE.md draws two rules from this: build hashes without the keys that are not meant to be sent, and apply overrides delete-on-nil (removing a key whose override is `nil`) rather than with `Hash#merge`.